**Q: A colleague told me the ActiveCampaign connector for Claude can look at tags but has nothing for creating or applying them. True?**

No. The connector's listing in the Claude marketplace includes `create_contact_tag` and `add_tag_to_contact` among its tools, and its description says you can connect ActiveCampaign to "organize contacts, add tags, and put your customer data to work." Your colleague may have seen the other three tag tools, which are `list_tags`, `get_tag`, and `get_contact_tags`. Taken together, the listing names five tag tools for the ActiveCampaign connector: three whose names begin with list or get, one with create, and one with add.